November 6, 2024, and January 21, 2025, mark two different kinds of events for early models on the Claude API. The November date was a retirement, and it applied to the Claude 1 and Claude Instant models. The January date was a deprecation announcement, and it named three models: Claude 2, Claude 2.1 and Claude Sonnet 3.